# Worked example: one public listing plus an enterprise URL for a Claude connector

A company called Example runs an MCP server that most customers can use with ordinary permissions. Its enterprise customers need elevated permissions and tenant-specific configuration. Claude supports serving both groups through two paths.

**The public path.** Example configures its connector with safe, broadly applicable defaults and submits it through Anthropic's directory submission form, the step that makes a server appear in Claude products. After review and publication it is a directory connector, shown as a named card with a logo.

**The enterprise path.** Example gives enterprise customers a separate server URL that carries the elevated permissions or tenant-specific configuration. They add it as a custom connector, meaning a connector that a user or an organization Owner adds by entering its URL. If that separate URL is `https://mcp.example.com/`, an Owner can follow this link to prefill the org-wide connector dialog:

```text
https://claude.ai/admin-settings/connectors?modal=add-custom-connector&connectorName=Example&connectorUrl=https%3A%2F%2Fmcp.example.com%2F
```

The `modal` parameter must be `add-custom-connector`, and `connectorUrl` is percent-encoded. An install link only prefills the form. It doesn't bypass the user's review or grant the server any permissions that the user hasn't confirmed.

**What enterprise users see.** Although Example also has a reviewed listing, Claude treats the separate URL as a custom connector. It is labeled as custom, and Claude can mark the connector's open MCP Apps **Unverified**. File transfers and Anthropic-held client credentials aren't available to custom connectors.

**The product docs.** Example should describe both paths in its own product documentation: the directory listing for general customers and the separate custom connector URL for enterprise customers.